**Is the VS Code version of Claude Code a different engine from the terminal one? And where does Slack fit in?**

They run on the same engine. Claude Code uses the word "surface" for any place you access it, and the surfaces are the CLI, VS Code, JetBrains, Desktop, and claude.ai. Every one of them shares one engine underneath.

Slack is not counted as a surface, and neither is the Chrome extension. Both are integrations, meaning they connect to one of the surfaces instead of being a surface in their own right.